**Questions developers ask about caching conversations with Claude**

Prompt caching on the Messages API reuses conversation text up to a `cache_control` marker. Automatic caching passes that field at the top level of the request, and the `usage` field of each response reports the result.

**Why do both cache counts show 0 at the start of my chat?**
The request may be too short to cache. On Claude Opus 5.5 the minimum is 512 tokens, counting the system prompt. `cache_read_input_tokens` and `cache_creation_input_tokens` both stay at 0 until the conversation reaches that length.

**Why does Amazon Bedrock return a 400 error?**
On models without automatic caching there, Bedrock (`bedrock-runtime`) rejects the top-level `cache_control` field. Place the marker on the newest message yourself each turn. InvokeModel takes `cache_control` at the end of that message, and Converse takes a `cachePoint` after the end of it.

**My read count dropped from one turn to the next. What should I suspect?**
Three causes are usual: an earlier message was changed, more than five minutes passed between requests, or one request added 20 or more content blocks.

**The user answered two minutes after Claude finished. How could the cache expire?**
Expiry comes five minutes after the start of the most recent request that used the cache, not after the reply ends. If Claude needed four minutes to reply, the user had only one minute left.

**Can the API tell me what changed?**
Cache diagnostics on the Claude API does this. Send a `diagnostics` field on every request with the previous response's id, using null on the first turn. In Python it reads `diagnostics={"previous_message_id": previous_response.id}`. The response names what differs from the previous request, whether the model, the system prompt, the tools or the messages.